While drafting release notes for a beekeeping-records app, a technical writer keeps stopping at words that the engineers use about Claude and language models. Web searches return several definitions for each, and she can't tell which to trust. She has started messaging the developers one word at a time, which slows everyone down.

The Claude Platform documentation includes a Glossary for this need. It collects key terms and concepts for working with Claude and with language models, and it is found at:

```
https://platform.claude.com/docs/en/about-claude/glossary
```

Its scope suits her, since it covers both Claude and language models more broadly, and her unfamiliar words come from both. She can keep the Glossary open beside the draft and check there first whenever a term stops her. It is one of the five learning resources that the documentation lists.